**Validation fails on Claude's tool input: answer it and allow a retry**

Suppose your validation step inspects a `tool_use` block, Claude's request to run a tool, and finds that a required parameter is absent. The conversation does not have to end there. When your code tells Claude what was wrong, Claude can repeat the call with corrections. In the Claude API, that message is a `tool_result` block whose text states the error and which has `"is_error": true` set.